A museum's digital archivist plans to send Claude scanned letters and catalogue PDFs in bulk, get answers in a fixed format, and have sources cited. To shortlist models, her developer reads each item's `capabilities` object in the Anthropic Terraform provider's `anthropic_models` data source.

`image_input` and `pdf_input` tell whether a model accepts image and PDF content blocks. `batch` reports support for the Batch API, and `citations` reports support for citation generation. `structured_outputs` covers structured output, JSON mode and strict tool schemas. Those five match the archive's needs.

Three other keys carry extra detail. `effort` gives effort (reasoning_effort) support and the available levels. `thinking` gives thinking capability and the supported type configurations. `context_management` gives context management support and the available strategies, with nested entries `clear_thinking_20251015`, `clear_tool_uses_20250919` and `compact_20260112`.